**Q: Left `workflows.predefined_agents` empty. What model do the workers use, and how would I get `claude-haiku-5-5` in there?**

With an empty list, a Claude Managed Agents workflow defines every worker itself as an inline agent, and inline agents use the model of the agent that the session runs. To bring a second model into a run, create an agent on that model first and list it. In Python:

```python
reader = client.beta.agents.create(
    name="reader",
    model="claude-haiku-5-5",
)

lead = client.beta.agents.create(
    name="lead",
    model="claude-opus-5-6",
    multiagent={
        "type": "multiagent_20261001",
        "workflows": {
            "type": "enabled",
            "predefined_agents": [{"type": "agent", "id": reader.id}],
        },
    },
)
```

Here inline agents run on `claude-opus-5-6`, while the listed reader runs on `claude-haiku-5-5`. A run can use both kinds. Managed Agents is in beta, and this `multiagent` type is unavailable on Amazon Bedrock.